A feature may have no tolerance callout of its own while the drawing prints a general note such as "Unspecified tolerances ±0.005 in". Applying that stated note to the feature is reading, because the tolerance is on the drawing. What remains forbidden is taking a tolerance from the feature type or from what is typical where the drawing states none. The customer-inquiry-intake skill in Anthropic's Claude for Manufacturing plugin handles the permitted case by citing the note next to the feature and recording it as `reading_basis: general_note`.